`client_credentials` tokens that Microsoft Entra issues through Entra Workload Identity on Azure Kubernetes Service (AKS) default to a random lifetime of 60 to 90 minutes, measured between the `iat` and `exp` claims. These are the tokens an AKS workload exchanges for Claude API access. Their lifetime differs from that of the managed identity path, where tokens carry up to 24 hours.